**`preferredNotifChannel` in Claude Code**

`preferredNotifChannel` is a string setting that chooses how Claude Code notifies the user when a task completes or a permission prompt is waiting. The default is `"auto"`, and the key is accepted in user, project, local, and managed settings files. In `/config` it is labeled **Local notifications**. Notifications from a mod follow this same setting.

```json
{
  "preferredNotifChannel": "terminal_bell"
}
```